Someone who needs to find and price floor tile, wall tile or vinyl flooring for a project in the US can look in the Claude marketplace on claude.com, where a plugin is listed for that job. The tile it covers is ceramic and porcelain, and it handles both locating products and pricing them. That plugin is called Flume.